`endpoint_url` is a read-only string attribute of the `anthropic_telemetry_destination` data source in Anthropic's Terraform provider. It holds the base URL of the destination's OTLP/HTTP endpoint, returned exactly as it was registered. When delivering, the API adds the per-signal path, for example `/v1/traces`, to this base URL. The exception is a destination that has `traces.endpoint_url` set, where the API does not append the path.